`/claude-api cost-optimize`, the Claude Code cost audit command, was run by Anthropic on four public benchmarks with Opus 5.5 as the baseline. On LegalBench it cached part of the prompt, set low effort, and processed tasks through the lower cost Batch API. Cost dropped by ~67%, thinking tokens dropped by ~84%, and accuracy moved by less than a point. On tau2-bench retail it found that ~93% of the prompt could be cached, which reduced spend by ~73% with no change in the pass rate.